User OAuth with Whiteboard scopes was the verified working authentication path for two Zoom Whiteboard MCP (Model Context Protocol) tools. This finding is reported by the Whiteboard MCP reference in the Zoom plugin, a partner-built Claude plugin in the anthropics/knowledge-work-plugins repository. The verification it records applies to these tools:

- `list_whiteboards`
- `get_a_whiteboard`

A scope here is a named permission carried by the OAuth access token.